# How to Mark a User Profile's Account as Suspended with the Claude API

A user profile is the Claude API's record of an entity that your platform serves. Its `external_user_details` object holds details about that entity as your platform states them, including `account_status`. These steps set that field to `suspended` with curl.

1. Put the profile's ID in `USER_PROFILE_ID` and your API key in `ANTHROPIC_API_KEY`.
2. Check the beta headers that your client sends. The `external_user_details` parameter is not accepted under the legacy `user-profiles-2026-03-24` and `user-profiles-2026-08-18` beta headers.
3. Send the update to the Update User Profile endpoint:

```bash
curl https://api.anthropic.com/v1/user_profiles/$USER_PROFILE_ID \
    -H 'Content-Type: application/json' \
    -H 'anthropic-version: 2026-10-21' \
    -H "Authorization: Bearer $ANTHROPIC_API_KEY" \
    -d '{
          "external_user_details": {
            "account_status": "suspended"
          }
        }'
```

4. Read the response. A 200 returns a `UserProfile` object whose `type` is `"user_profile"`. The example response carries `id`, `access_type`, `created_at`, `updated_at`, `enforcement_actions`, `enforcement_status`, `external_user_details`, `metadata`, `name` and `programs`, and the account status sits inside `external_user_details`.

The body names one field because `external_user_details` is updated field by field. A field that you send replaces its stored value, and the fields that you omit are untouched.

One limit applies to reversing the change. After a value in `external_user_details` has been set, it cannot be cleared, and sending `null` is rejected. To move the account out of `suspended`, send another value in its place; the example profile shows `"active"` as an `account_status`.